Before opening a pull request, Adaeze wants feedback on all six commits of her feature branch. She had been pasting a combined diff into Claude Code by hand.

The `/code-review` command covers this. Claude Code 2.1.329 (November 19, 2026) changed `/code-review` with no target so that, on most models, it reviews the whole branch against the default branch. The release also fixed the command losing the diff on multi-commit branches. Adaeze just types:

```
/code-review
```

Reviews of an existing pull request changed too. From that release, `/code-review <pr number> --fix`, and `/code-review` given a pull request URL, stop without reviewing when `gh pr diff` is refused or fails. If Adaeze points the command at a teammate's pull request and no review appears, `gh pr diff` is the first thing for her to check.